A banking analyst rereads his slide on AI in fintech and finds it thin: nothing on it speaks to neobanks. He wants one more fact, he wants the rest of the slide left alone, and he wants to know where the fact came from.

Claude for PowerPoint covers all three. He selects the slide and types an instruction such as "Add a data point about how AI is reducing fraud losses for neobanks specifically." Claude adds the bullet to the selected slide and touches nothing else. The new content lands in the correct text box with formatting that matches the existing text. Claude also tells him where it sourced the additional data.